A Windows developer on a company-managed laptop tries to start a coding session inside his Linux subsystem and is blocked. His administrator added a setting to the local configuration file to allow it, with no result.

The relevant key in Claude Desktop on 3P (third-party deployments) is `disableWslSessions` ("Block WSL sessions", a boolean since 1.19367.0). It blocks Code sessions inside WSL, a place Windows endpoint policy does not reach. Left unset, it blocks them on managed devices, which explains the developer's symptom.

This key works from an MDM profile only. The local configuration file cannot set it, a bootstrap server's response is ignored, and the Admin Console does not offer it. On a device with any managed configuration, the one way to permit WSL sessions is a machine-wide value of `false` under `HKLM`, so that is where the administrator must set it.